The `/claude-api` skill in Claude Code received two updates in version 2.1.314 on October 30, 2026. Its Datadog setup for API tracing began sending the header below, as the Console does. Its install instructions for `ant` also dropped the macOS `xattr` step, which had become outdated.

```
dd-llmobs-enabled: true
```